**Questions and answers: where interleaved thinking runs on both Claude APIs**

*What is the feature, and how widely is it offered?*
Interleaved thinking means that Claude can think after a tool returns, before its next call or answer. Select models have it, some with Available status and some in beta.

*Which models work on all of the Claude API, Claude Platform on AWS and Claude Models on Google Cloud (Anthropic managed)?*
Each of these platforms makes it available, in the Messages API and Managed Agents alike, for Claude Haiku 5.5; Claude Sonnet 4.6, 5, 5.5 and 5.6; Claude Opus 4.6, 4.7, 4.8, 5, 5.5 and 5.6; and Claude Fable 5, 5.1 and 5.2.

*How do the three differ?*
The Mythos family is the difference. The Claude API adds Claude Mythos 5, 5.1, 5.2 and Claude Mythos Preview. Claude Models on Google Cloud (Anthropic managed) adds Claude Mythos 5, 5.1 and 5.2 without the Preview model. Claude Platform on AWS has no Mythos model on its list. These differences hold for both APIs.

*What about Claude Haiku 4.5 and Claude Opus 4.5?*
All three platforms carry them in beta, and only for the Messages API. They need the deprecated extended thinking and the header `interleaved-thinking-2025-05-14`.

*What is the data handling status?*
The feature is eligible for HIPAA readiness. It is also eligible for zero data retention, subject to restrictions on Covered Models. This status applies to the `/v1/messages` endpoint.